Left unconfigured, `AsyncAnthropic` in the Anthropic Python SDK sends its requests through `httpx2`. Improving async performance by replacing that backend involves an install step and a constructor argument. The pip extra adds `aiohttp` support, and the `http_client` argument receives an instance of `DefaultAioHttpClient`, a class imported from `anthropic`.

```bash
pip install "anthropic[aiohttp]"
```

```python
import asyncio
from anthropic import AsyncAnthropic, DefaultAioHttpClient


async def main() -> None:
    async with AsyncAnthropic(http_client=DefaultAioHttpClient()) as client:
        message = await client.messages.create(
            model="claude-opus-5-6",
            max_tokens=1024,
            messages=[{"role": "user", "content": "Describe a lighthouse."}],
        )
        print(message.content)


asyncio.run(main())
```